`meta.ID`, where `meta` is the value returned by `client.Files.Upload`, identifies a file uploaded to the Claude Files API. In the Claude API Go SDK (1.65.0 or later, no beta header), this `ID` field is the `file_id` that subsequent message requests use to reference the file.

```go
meta, err := client.Files.Upload(ctx, anthropic.FileUploadParams{
    File: anthropic.File(f, "upload_me.txt", "text/plain"),
})
if err != nil {
    log.Fatal(err)
}
fmt.Println(meta.ID)
```

If the file was uploaded with an expiry and that time has passed, a message that references it fails.